verify-log-hygiene is the example Claude Code skill in Delba de Oliveira's July 22, 2026 article on verification loops. It is meant for diffs that touch error handling or logging, and its frontmatter sets `allowed-tools: [Read, Edit, Grep]`. The body tells Claude what to check, report and fix:

```
Read the error-handling paths in the current diff.

For each log call on an error path, confirm it includes the request ID
and does not pass the request body, headers, or any user-supplied payload.

Report each violation with file:line, then fix it: add the request ID
where it's missing and strip the payload from the log call.
```